**Ultracode in the Claude Code VS Code extension**

**Ultracode** is a switch in the model picker, shown when the model supports it. With the switch on, Claude plans a multi-agent workflow for each substantive task in the current session. Ultracode requires dynamic workflows. To find it, open the model picker by clicking the current model's name at the bottom of the prompt box, or by typing `/model` there.